**Where the Community label appears in Claude**

The **Community** label identifies a connector built by a third-party developer that Anthropic screened but hasn't reviewed in depth. Claude displays it in two lists: the Connectors Directory, which is the catalog of connectors, and the user's own connectors list at https://claude.ai/customize/connectors/yours. On the page for an individual Community connector, Claude also explains what the label means.